Text from Claude feeds the speech engine of a bedtime-story speaker app as it streams. The Ruby developer fears that switching models mid-story means closing the connection, opening another, and stitching the two outputs together.

The Ruby SDK's client-side fallback middleware (beta), `Anthropic::BetaRefusalFallbackMiddleware`, does the joining. When it retries a refusal, it adds the fallback model's events to the stream that is already open. The app sees:

- one `message_start`
- a `fallback` block at each handover between models
- `usage.iterations` in the final `message_delta`

When the refusal allows it, the fallback model continues the partial output. If the API rejects that form of request, the middleware sends the retry once without it.

In Ruby, a streamed refusal is retried only when it carries a credit token. One with no token is returned to the app, whether it comes before any output or partway through.